**Timeline: the Claude Sonnet line from September 28 to November 30, 2026**

Three announcements within four days, plus one scheduled date, shaped planning for teams that used Claude Sonnet models.

**September 28, 2026: a new model.** Anthropic released Claude Sonnet 5.5 under the ID `claude-sonnet-5-5`. It arrived on five platforms:

- the Claude API
- Claude in Amazon Bedrock
- Claude Platform on AWS
- Claude Models on Google Cloud (Google managed)
- Claude in Microsoft Foundry

**September 30, 2026: a deprecation.** Two days later, Anthropic announced that Claude Sonnet 4.5 (`claude-sonnet-4-5-20250929`) was deprecated. The announcement named Claude Sonnet 5.5 as the recommended model to migrate to.

**October 1, 2026: wider feature support.** Dreams, a feature in research preview, added Claude Sonnet 5.5 to its supported models, together with Claude Opus 5.5 and Claude Fable 5.1.

**November 30, 2026: scheduled retirement.** This was the date set for retiring Claude Sonnet 4.5 on the Claude API, two months after the deprecation notice.

**Reading the dates correctly.** Deprecation and retirement were separate events: September 30 was the announcement, and November 30 was the scheduled end. The retirement date was stated for the Claude API, while the launch of Claude Sonnet 5.5 covered all five platforms, so the two lists should not be treated as the same. A team that ran `claude-sonnet-4-5-20250929` on the Claude API had its recommended replacement available on that platform before the deprecation was announced. The Dreams update extended model support only, and Dreams was still labeled a research preview on that date.